**Q: How should a transcript exporter decide between retrying and giving up on `Remote session not found.` from the Compliance API?**

Let the remote session list decide. Remote sessions run in the cloud and have `cse_...` IDs, and you can confirm both the ID and its `status` here:

```text
GET /v1/compliance/apps/sessions/remote
```

If the session shows `pending`, it has no transcript yet, so retry the messages call after it leaves that status. A session that no longer appears in the list has been deleted, and its transcript is not retrievable, so further attempts serve no purpose. This is one of the 404 `not_found_error` responses where a later retry can succeed, even though most Compliance API 404s should not be retried.